**Q: My serializer writes `null` for any field I don't set. I figured null always means "don't touch this" when updating a Claude API service account. Is that safe?**

It is safe for one field and destructive for the other. In the Claude API's Update Service Account endpoint (`POST /v1/organizations/service_accounts/{service_account_id}`), `organization_role: null` leaves the role unchanged, but `description: null` clears the description, which is then stored as an empty string. This body therefore keeps the role and erases the description:

```json
{
  "description": null,
  "organization_role": null
}
```

To preserve a description, configure your serializer to omit the `description` key altogether. For `organization_role`, omitting the key and sending `null` have the same effect.